### Finding which tool, subagent or memory file takes up context

To see what a specific MCP tool, subagent or loaded memory file costs in tokens, a TypeScript Agent SDK application calls `getContextUsage()` and reads the matching collection. Memory files, described by `path`, `type` and `tokens`, are in `memoryFiles`. Subagents, described by `agentType`, `source` and `tokens`, are in `agents`. Individual MCP tools carry `name`, `serverName`, `tokens` and optionally `isLoaded`, and they are in `mcpTools`.

```typescript
// q is the Query object that query() returned
const { memoryFiles, agents } = await q.getContextUsage();
memoryFiles.forEach((f) => console.log(f.path, f.tokens));
agents.forEach((a) => console.log(a.agentType, a.tokens));
```